**I inherited a customer isolation policy for Claude Platform on AWS. Our roles only sign requests with SigV4, so is the second statement dead weight?**

```json
{
  "Version": "2012-10-17",
  "Statement": [
    {
      "Effect": "Allow",
      "Action": "aws-external-anthropic:*",
      "Resource": "arn:aws:aws-external-anthropic:us-west-2:123456789012:workspace/wrkspc_01AbCdEf23GhIj"
    },
    {
      "Effect": "Allow",
      "Action": "aws-external-anthropic:CallWithBearerToken",
      "Resource": "*"
    }
  ]
}
```

For a SigV4-only role, yes, and you can omit it. The first statement does the isolating: it restricts the role to that one customer's workspace ARN. The second has a single job, which is letting the role authenticate with an API key. `CallWithBearerToken` does not bind to a workspace ARN, so the first statement cannot grant it, and it needs its own `Allow` on `Resource: "*"`. Keep both statements for any customer role that uses an API key.